**Assessment and cheating: Syracuse University's position on AI in coursework**

Syracuse University rolled out Claude to every student, faculty member and staff member, and many educators would ask whether such access invites cheating. Jeff Rubin, the university's Senior Vice President and Chief Digital Officer, took up the question in a customer Q&A published by Anthropic. He started with the assignment itself. An instructor who sets a plain written task such as "write me a paper on this aspect of World War II" is, in his words, "begging for people to use AI to answer it." He added that he did not mean this as a criticism of faculty.

His remedy was to change assessment, meaning the projects, reports and exams through which instructors measure learning. Faculty, he argued, have to be shown how to do this in the age of AI. At Syracuse that work falls to the university's educational series. Rubin, who has taught at Syracuse for 30 years, said he had changed assessment in his own classes, and his verdict was "It works."

The focus on instructors was deliberate. Rubin observed that the debate concentrates so heavily on students that people forget another group: "we've got to educate the educators."

He also put cheating in historical perspective, saying it has been around as long as education. From that he drew a rule about whom teaching should serve: the students who want to learn, and not the group that wants to cheat. For those willing students, he held, AI means learning even more, and learning it faster.